A script that edits profiles (named sign-ins) in the `ant` CLI for Claude Platform has six key names to work with. Three end in `_id`: `organization_id`, `workspace_id` and `client_id`. Two end in `_url`: `console_url` and `base_url`. The last is `scope`. The command that writes them is `ant profile set`. If the script changes `workspace_id`, the profile's existing token is not moved to the new workspace, and someone has to repeat `ant auth login` under that profile to mint a matching one.